**Designing a harness: should tokens-remaining go in the model's view?**

*I'm deciding what status info my agent loop passes to Claude Fable 5 each turn.*

Leave it out if you can. Your harness, the code that runs the agent loop, should avoid surfacing explicit context-budget counts to Claude Fable 5 where possible. In very long sessions the model can occasionally propose starting a new session, offer to summarize and hand off, or trim its own work, and a visible countdown of remaining tokens is the most frequent trigger for that.

The behavior is rare, and the countdown is its most common cause rather than its only one. When the count has to be shown, add a prompt line reassuring the model that it has ample context left and should continue the work.